The number of required properties remaining on a class decides how it can be built in v13 of the Claude API C# SDK (API version `2026-10-21`), where one-value enums no longer need to be set. With one remaining, the value can be passed straight to a new constructor. With zero remaining, an empty argument list is enough, as with `new BetaManagedAgentsAlwaysAllowPolicy()`. The beta class `BetaManagedAgentsTextBlock`, which still requires `Text`, allows both of these forms:

```csharp
new BetaManagedAgentsTextBlock { Text = "Hello Claude!" };
new BetaManagedAgentsTextBlock("Hello Claude!");
```